**Giving every model a 200K window through a gateway policy**

An organization that wants Claude Code to size all models at 200K tokens, with 1M context switched off, can push that from its Claude apps gateway. Expect a prompt: each developer working interactively must accept the security approval dialog before the change applies. This differs from `CLAUDE_CODE_AUTO_COMPACT_WINDOW`, which needs no approval. The variable to add under the policy's `env` is `CLAUDE_CODE_DISABLE_1M_CONTEXT`:

```yaml
managed:
  policies:
    - match: {}
      cli:
        env:
          CLAUDE_CODE_DISABLE_1M_CONTEXT: "1"
```